HIPAA readiness does not extend to thinking titles, the short status lines that the Claude Messages API streams in beta while Claude thinks. If an organization is HIPAA-enabled, every request carrying the `thinking-display-titles-2026-12-01` beta header returns a 400 error. Requests from such an organization should leave the header out and set `thinking.display` to a value other than `"titles"`.